Job seekers abandon a résumé builder while it rewrites their work history through the Claude API. The founder would spend somewhat more per résumé to keep them, though not without bound, and needs a clear way to say so.

`/claude-api latency-optimize` asks "Can cost per task go up?" and offers three standard levels:

- "No extra cost", the default: total cost per task stays at or below today's. Paid options count only if savings elsewhere cover them.
- "Up to double today's cost": total cost per task stays within twice today's.
- "No cost limit": latency is the priority, whatever it costs per task.

The middle level matches this founder's position. Each level concerns the total cost of one task, here one rewritten résumé. If the question goes unanswered, "No extra cost" applies, and levers that cost money are still described with their price.